# Troubleshooting: a Managed Agents tool call came back `deny`

**Symptom.** In a Claude Managed Agents (beta) session, an `agent.custom_tool_use` or `agent.mcp_tool_use` event shows `evaluated_permission` (the server's permission decision) set to `deny`.

**Can the client override a denied custom tool call by running it anyway?** No. That call is not the client's to run. The server closes it with its own error result, and sending `user.custom_tool_result` for the id changes nothing.

**Finding the cause.** Look at `evaluation`, the field that names the resolved `permission_policy` behind the decision: `always_allow` (paired with `allow`), `always_ask` (paired with `ask`) or `auto` (an individual judgement by the server).

*`evaluation` is missing.* The server refused the call before any policy applied. For a custom tool, one cause is that the tool was removed from the session. For an MCP tool, one cause is that the named tool is not enabled in the session, and such a refusal is the only case in which an `agent.mcp_tool_use` event lacks `evaluation`. MCP events recorded before the field existed read as the arm their permission implies: `always_allow` for `allow`, `always_ask` for `ask`.

*`evaluation.type` is `auto`.* Read `reason_code` on the nested `deny` judgement. Either way the call does not execute, and an error tool result takes its place.

- "high_risk": the server judged this invocation high-risk.
- "indeterminate": the server reached no judgement and did not hold the call for client approval. Check whether the organization is out of credits or has hit a spend limit, which are two possible causes.

*The code is unfamiliar.* `reason_code` comes from an open registry and can be up to 64 characters long. A client has to accept values other than those two without failing.